Expect a string or null, never true or false, when reading the old and new values of an organization's default worker pool or default worker environment for Claude Code. The Claude Compliance API supplies them as `previous_value` and `current_value`, both optional, on entries in the `updates` of a `ClaudeOrganizationSettingsUpdated` activity from `GET /v1/compliance/activities`. A default pool change has the `type` `"claude_code_default_worker_pool_id"`, and a default environment change has the `type` `"claude_code_default_worker_environment_id"`.